A continuous improvement lead is mapping what happens after an inspector rejects parts. He wants to know where the write-up goes next and how to judge whether the step is working.

Claude for Manufacturing links its skills into chains, and `ncr-writeup`, which writes the nonconformance report (NCR), starts two of them. It is step 1 of Chain 2, inspection to CAPA (corrective and preventive action), where it feeds the `root-cause-capa` skill. It is also step 1 of Chain 5, supplier escape to alternate source. Where the cause turns out to trace to purchased material, that chain runs on through `root-cause-capa` into sourcing.

The skill has two metrics. One is nonconformance closure time. The other is escape response time, the clock from detection to customer notified.